**Worked example: choosing an API with the discover component**

Suppose a developer is designing an app and needs to find an API for one of its features. The developer has added Orbit by Postman API and MCP Server, a plugin from the Claude marketplace that lets users discover APIs using Postman Orbit. According to the plugin's listing, Postman Orbit is a search API that is agent-friendly and designed for AI-powered app design.

The plugin includes two components. One, named Orbit, connects to mcp.buildwithorbit.ai. The other, named discover, is the one that looks for APIs, and it does so with Orbit's agent-friendly search. The developer's work with discover can be followed in three stages.

1. **Search.** The discover component searches for APIs and returns endpoints as its results.
2. **Evaluate.** The returned endpoints come with `evaluateGuide` fields. These fields show what each API can do and what it can't do, so the developer reads them to see whether a candidate covers the feature the app needs.
3. **Pick and brief.** Once the developer picks from the results, discover can generate an integration task brief for the chosen ones.

In this example, the developer might set aside a result whose `evaluateGuide` field shows that the API can't do what the feature requires, pick one that can, and have discover produce the integration task brief for that pick.